`resources:` is the argument of `client.beta.sessions.create` in the Ruby SDK that mounts an uploaded file into a new Claude Managed Agents session. It is an array of hashes. A file entry carries `type: "file"`, the uploaded file's ID as `file_id`, and a `mount_path` giving the location of the mount. The same call names the agent and the environment, and this example also enables `async_tools`.

```ruby
session = client.beta.sessions.create(
  agent: agent.id,
  environment_id: environment.id,
  async_tools: {type: "enabled"},
  resources: [
    {
      type: "file",
      file_id: file.id,
      mount_path: "/data.csv"
    }
  ]
)
```